**Which decisions of the MCP Governance Working Group need Core Maintainer sign-off after the group agrees?**

Three kinds of change in the Model Context Protocol (MCP) Governance Working Group go from working group consensus to Core Maintainer approval:

- revisions to the content of the Code of Conduct
- a new doc under `docs/community/` that sets no policy
- amendments to the group's own charter

Core Maintainer approval is also required to expand the group's scope. Check whether a new doc really sets no policy before using this route. A new governance policy instead needs consensus to sponsor, a Process SEP (a SEP that changes a governance process), and a Core Maintainer vote.